**When a small delegation edit leaves the rest intact**

Sending just the one delegation setting that changes is safe under a single condition in the Claude Managed Agents beta. The agent's stored `multiagent` block and the incoming update have to share one particular type, `multiagent_20261001`. The API then merges the two, and settings that the request skips stay as they were at the block's top level, within `subagents` and within `workflows`. Two things are still replaced inside that merge: a `predefined_agents` list that is sent, and a setting sent with a new `type`.